Every Monday, a bot at a ticketing company for regional theaters merges dependency updates automatically as long as only the middle number of the version changes. One of those dependencies is `Anthropic`, the NuGet package for the Anthropic C# SDK, which the company's .NET service uses to have Claude draft replies to refund requests. The developer wants to know whether that rule is safe.

It is usually safe, without a strict guarantee. The package generally follows Semantic Versioning (SemVer 2.0.0), the major.minor.patch convention in which breaking changes belong in major releases. However, certain backward-incompatible changes may be released as minor versions: changes to technically public internals that aren't intended or documented for external use, and changes not expected to affect the vast majority of users. For `Anthropic`, the developer makes the bot build the service and run its tests before merging a minor update.